An online bookshop generates catalog blurbs overnight through batch processing on the Claude API, and it also runs a live shopping chat. The chat already has declined requests retried automatically, so a developer plans to copy the same request field into the nightly job through a shared helper.

That field is `fallbacks`, which turns on server-side fallback, the Messages API beta that runs a refused request again on another model. It has three conflicts. A request can't combine `fallbacks` with batch processing, with a fallback credit token, or with the client-side fallback middleware, where the SDK does the retrying.

So the helper should add `fallbacks` to the live chat calls and omit it from batched blurbs. It must also omit the field from any request that carries a fallback credit token or goes through the client-side middleware. For each request, the shop picks either server-side or client-side fallback.